**Opus 5.5 main agent with Haiku 5.5 subagents**

The Claude Cookbook's latency guide, published November 2, 2026, showed a subagent pattern on the Claude API in which Opus 5.5 acted as the main agent deciding an insurance claim. It handed three independent fact lookups to Haiku 5.5 subagents, which are faster and cheaper, and decided from their answers. Only Opus 5.5 received the underwriting manual, since the subagents just looked up facts. All requests ran at low effort, and the answers were checked to confirm accuracy did not degrade.